**`display_name` and `user_profile_id` on `org_external_storage_created`**

`display_name` and `user_profile_id` are optional fields of the `org_external_storage_created` activity, which the Claude Compliance API feed (`GET /v1/compliance/activities`) records when an organization registers a bucket it owns as External Storage. `display_name` is the storage's display name and is absent when none was set. `user_profile_id` is the tagged ID of the user profile that the External Storage is bound to, and it is absent when the storage is not bound to one.